There is no user behind a utility company's meter-reading anomaly explainer, so its developer wonders what name will appear on the token Okta gives it. She needs that answer to tell Anthropic which caller to trust.

Under Workload Identity Federation (WIF), a workload exchanges its Okta JWT for a short-lived Claude API access token. For an Okta service app using the `client_credentials` grant, Okta fills in two claims predictably:

- `sub` is the application's **Client ID**, generated when the app integration was created, such as `0oa1b2c3d4e5f6g7h8i9`.
- `iss` is the authorization server's issuer URL, such as `https://acme.okta.com/oauth2/aus1a2b3c4d5e6f7g8h9`.

Both map onto the Anthropic configuration. The issuer URL goes in the federation issuer's `issuer_url`. The Client ID goes in `subject_prefix`, inside the `match` block of the federation rule that links matching tokens to an Anthropic service account.